**Q: I'm new to server-side fallback on the Claude API and have no idea which backup model to choose. Can Anthropic just pick?**

Yes. Server-side fallback is the beta feature that retries a safety-classifier refusal on another model. Send the `server-side-fallback-2026-07-01` header and put this in the `beta/messages/create` body:

```json
"fallbacks": "default"
```

This is default routing. The category of the refusal determines which model gets the retry. Anthropic defines that routing separately for each model and may change it, so the model chosen today might not be the one chosen later.

The cost is control. `"default"` gives you no entry on which to put options for the fallback attempt. If you need to decide those settings yourself, pass a list that names the models instead.